A help desk tool for a printer manufacturer sends the same long troubleshooting manual as Claude's instructions on every customer question. Only the question changes between calls, and the C# developer wants that repeated manual to be reused across requests.

Prompt caching on the Claude API fits this case. In the C# SDK, he passes the system prompt as a list of text blocks and sets `CacheControl` on the block that holds the manual:

```csharp
System = new List<TextBlockParam> {
    new() {
        Text = longSystemPrompt,
        CacheControl = new CacheControlEphemeral(),
    },
},
```

`CacheControlEphemeral` sets `Type = "ephemeral"` automatically, so an empty constructor call is enough. The list form matters here because `CacheControl` is a property of `TextBlockParam`, and the collection has to be a concrete `List<TextBlockParam>` for the assignment to `System` to convert.